**Q: Cancelled meetings just get dropped from the Common Room weekly brief with no comment, right? And what about ones where it's hard to tell?**

Yes, cancelled meetings are left out without comment. The briefing guide for the weekly-prep-brief skill in the partner-built Common Room plugin tells Claude to exclude them silently. A meeting whose status is unclear is handled differently: Claude includes it in the brief and attaches this note:

```
[Status unclear — confirm this meeting is still on.]
```

Silent exclusion therefore applies to meetings that are cancelled, while an uncertain meeting stays in the brief with a prompt for the rep to confirm it.